**A nightly job where nobody is watching**

An orchard management service generates a frost-risk report at 3 a.m. with no human in the loop, and the whole job is pointless if the PDF isn't handed back.

The Claude API's code execution tool delivers files through `$OUTPUT_DIR`, a new, empty directory given to each shell command. The tool description tells Claude to share files by copying them there. Claude, however, doesn't receive the result's `content` list, where captured files appear as `file_id` entries, so it needs other evidence that the handoff happened.

The service's prompt should ask Claude to copy the file and list the directory within one command:

```bash
python /tmp/make_report.py && cp /tmp/report.pdf "$OUTPUT_DIR/" && ls "$OUTPUT_DIR"
```

The `ls` output confirms the capture. A separate listing command would be given its own empty directory.